The offset binary method is how Voyage AI represents bit-packed embeddings when `output_dtype` is `binary` on a supported model. First, each embedding value becomes one bit: 0 if it is less than or equal to zero, 1 if it is positive. Groups of eight bits are then packed into an integer, with the leftmost bit as the most significant. The sequence 01001101 converts directly to 77, which is the `uint8` result for `ubinary`. For `binary`, the offset gives the `int8` value -51, since 77 - 128 = -51.